**Measured limits versus required code in the `build-mcp-app` directory checklist**

The `build-mcp-app` skill, in the `mcp-server-dev` plugin of anthropics/claude-plugins-official, has a checklist for submitting a remote MCP app to the Claude connector directory. Its eight areas are auth, tool annotations, tool names, widget layout, theming, external links, helper tools and screenshots. Three of them, tool names, widget layout and screenshots, are stated partly as numbers. A widget here is the interactive UI that the app renders inline in chat.

| Area | Number | Accompanying rule |
|---|---|---|
| Tool names | 64 characters or fewer | Snake case or kebab case |
| Widget layout: inline height | 500px at most | No nested scroll containers |
| Widget layout: touch targets | 44pt minimum | None |
| Screenshots: count | 3–5 | PNG format |
| Screenshots: width | 1000px or wider | Cropped to the app response only, with no prompt text in frame |

Name length and inline height are ceilings, touch-target size and screenshot width are floors, and the screenshot count is a range. Widget layout has one more condition, which is WCAG-AA contrast in both themes, light and dark.

Theming is checked differently, because it names specific code and gives no measurement. A widget must include a transparent background rule and a color-scheme tag:

```css
html, body { background: transparent }
```

```html
<meta name="color-scheme" content="light dark">
```

It must also adopt the CSS tokens of the host, the application displaying the widget, via `applyHostStyleVariables`.